A session id in the ACME retail demo represents one of two things: a demo profile or the single merchant. The retail example in anthropics/commerce-agents relies on shared host code for this handling of sessions and identity. That shared code, used across the repository's vertical demos, is kept in `demo_common/` under `examples/`.